# Worked example: following a plugin preference through three admin changes

An org admin adjusts the installation preference of one plugin three times. Each change appears in the activity feed of Claude Platform's Compliance API as a `plugin_installation_preference_updated` activity, which this request selects:

```http
GET /v1/compliance/activities?activity_types[]=plugin_installation_preference_updated
```

All three records include `marketplace_id` and `plugin_name`, which are non-optional strings on this type.

**First change: the whole organization.** The admin sets a preference where none existed. `group_id` is null, which marks an org-level change. Because the action is an update, `installation_preference` holds the new value. `previous_installation_preference` is absent, since nothing was set earlier.

**Second change: one group.** The admin adds an override for a single group. Now `group_id` contains a tagged group ID and `group_name` gives the group's name. `previous_installation_preference` is absent again, even though the organization has a preference, because the field compares only with the same level and this group had no earlier value.

**Third change: clearing the override.** An excerpt, with placeholders in angle brackets:

```json
{
  "type": "plugin_installation_preference_updated",
  "marketplace_id": "<marketplace ID>",
  "plugin_name": "<plugin name>",
  "action": "deleted",
  "group_id": "<tagged group ID>",
  "group_name": "<group name>",
  "installation_preference": null,
  "previous_installation_preference": "<value from the second change>"
}
```

The `action` of `deleted` shows that an override was cleared, and `installation_preference` is null, as it is for delete actions.

If a member turns the plugin on or off for their own account during the same period, this filter will not show it. That action is recorded separately as `claude_plugin_enabled` or `claude_plugin_disabled`.